`rbac_role_permission_added` and `rbac_role_permission_removed` are the Activity Feed entries that record edits to the Inference hooks exclusion list in a Claude Enterprise organization. The exclusion list names the custom roles left out of inspection by your AI security server, and edits to it are logged as role permission changes. The same Activity Feed also keeps a record when someone changes the **Inspect** setting or the set of inspected roles.